**Worked example: starting from a public accession with nextflow-development**

Suppose a researcher asks Claude to reanalyze the public study GSE110004. A GSE accession and a request for GEO reanalysis are both listed triggers for nextflow-development, the skill in Anthropic's Bio-Research plugin (knowledge-work-plugins repository on GitHub) that runs the nf-core pipelines rnaseq, sarek and atacseq on local FASTQ files or public GEO/SRA datasets.

Because the data is public, the work begins at Step 0, data acquisition. A user who already had FASTQ files on disk would skip this step. The first command retrieves information about the study:

```bash
python scripts/sra_geo_fetch.py info GSE110004
```

At this point the skill has Claude pause for two confirmations from the researcher. One is which subset of samples to download, which matters if the study contains multiple data types. The other is the suggested genome and pipeline.

Next come an interactive download and the generation of a samplesheet, the CSV file that lists samples for the pipeline:

```bash
python scripts/sra_geo_fetch.py download GSE110004 -o ./fastq -i
python scripts/sra_geo_fetch.py samplesheet GSE110004 --fastq-dir ./fastq -o samplesheet.csv
```

Step 1 follows. The pipeline will fail without a passing environment, so this check comes before any pipeline run:

```bash
python scripts/check_environment.py
```

If the researcher's Nextflow is older than 23.04, the fix is `nextflow self-update`. If Java is absent or older than version 11, the fix is `sudo apt install openjdk-11-jdk`. A machine with no Nextflow at all gets it this way:

```bash
curl -s https://get.nextflow.io | bash && mv nextflow ~/bin/
```

Claude's instruction is to supply fixes for any failed critical check and to hold off until every check passes. HPC/Singularity setups are covered in references/troubleshooting.md.